**Confirming the planner knows its reviewer**

To confirm that the planner agent's roster includes the reviewer, look for the reviewer's ID and version in the output of the command below, which reads the planner's ID out of the lockfile with `jq`. Alongside that, count the entries in `claude-lock.json`; a complete setup shows four resources. Together these two checks verify the provisioning step of the road trip planner, the Claude Managed Agents quickstart in `anthropics/claude-quickstarts`.

```bash
ant beta:agents retrieve --agent-id "$(jq -r '.resources["./agents/roadtrip-planner.md"].id' claude-lock.json)" --transform multiagent
```